Admin permission is the requirement that separates the OpenTelemetry tracing options on Claude Platform. API tracing, which comes from the Claude API and is set up in the Claude Console or with the Admin API, requires it. The combined setup of API tracing plus SDK tracing requires it as well. SDK tracing on its own, which comes from the Anthropic SDK and is set up in code, has no required permission.